**After the June 2026 update, does Claude Opus still have different API rate limits from Sonnet and Haiku at some tiers?**

No. The Claude API rate limit change that Anthropic announced on June 26, 2026 gave Claude Sonnet and Claude Haiku the same rate limits as Claude Opus at every usage tier. There are three such tiers, Start, Build, and Scale, and the match holds at each one. An organization on the Build tier, for example, has the same limits for Sonnet and Haiku as it has for Opus. The actual numbers for your organization's tier are shown in the Claude Console.